**Can I clear old thinking and old tool results in the same Claude API request? I assumed I had to pick one.**

Both can run together. Context editing, a beta Claude API feature enabled with the `context-management-2025-06-27` header, removes selected content from the conversation before the prompt reaches Claude. Its two server-side strategies are thinking block clearing (`clear_thinking_20251015`) and tool result clearing (`clear_tool_uses_20250919`), and one request can list both in the `context_management.edits` array.

Order is mandatory: `clear_thinking_20251015` must come first in the array. A minimal value in Python looks like this:

```python
context_management = {
    "edits": [
        {"type": "clear_thinking_20251015", "keep": {"type": "thinking_turns", "value": 2}},
        {"type": "clear_tool_uses_20250919"},
    ]
}
```

Each strategy keeps its own settings, so the thinking `keep` value is configured independently of the tool clearing options.